Letting Claude look something up on the web while its reply streams takes one entry in the `tools` list of a Messages API request. Streaming means that the response is delivered incrementally as server-sent events. An example request pairs the model `claude-opus-5-6` with `max_tokens=1024` and supplies this entry:

```json
{"type": "web_search_20250305", "name": "web_search", "max_uses": 5}
```

The entry has three keys. `max_uses` is set to 5, `name` is `web_search`, and `type` holds the identifier of the web search tool, `web_search_20250305`.